**For the first heartbeat on a work item there's no previous timestamp yet. Do I put my own clock time in `expected_last_heartbeat`?**

No. On the Claude API's beta Record Heartbeat endpoint for self-hosted sandbox environments, a first heartbeat claims an unclaimed lease by passing the literal `NO_HEARTBEAT`:

```
POST /v1/environments/{environment_id}/work/{work_id}/heartbeat?expected_last_heartbeat=NO_HEARTBEAT
```

After that, each heartbeat should echo the `last_heartbeat` value the server returned previously, exactly as received. A mismatch produces 412 Precondition Failed, except that the server doesn't compare the value for a work item that is `stopping` or `stopped`. The pre-built environment worker in the SDKs and CLI makes these calls automatically.